**Q: How does the sample preview code in the Playground plugin's design template handle switching a shadow on and off?**

It uses a conditional expression on `state.shadow`. The playground skill's design-playground template (anthropics/claude-plugins-official) includes an example `renderPreview()` function, where `el` is the preview element and `state` holds the current values:

```javascript
el.style.boxShadow = state.shadow
  ? `0 ${state.shadowY}px ${state.shadowBlur}px rgba(0,0,0,${state.shadowOpacity})`
  : 'none';
```

When `state.shadow` is true, the shadow string is built from a leading `0`, then `state.shadowY` and `state.shadowBlur` in pixels, and a black `rgba` color whose opacity comes from `state.shadowOpacity`. When `state.shadow` is false, `el.style.boxShadow` is set to `'none'`, so the preview element shows no shadow.